**Masked values have to come from the original source**

Saved environment variable values for Code sessions are masked in the app, so a user who changes devices has to get them from wherever they first came from and enter them again. Plugins need attention too: their command permissions must be set, and any keys, sign-ins, or settings they depend on must be added. All of this is part of the user's setup on the new device after an administrator's copy of Claude Desktop on third-party (3P) data.